Google Cloud Storage buckets used as customer-owned storage for Enterprise Frontier Safeguards (EFS, beta) clear out Sealed Safety Data through their own lifecycle rules. The rules work in two stages. Each object is deleted after it's 28 days old, and it is permanently removed at least a day later. Sealed Safety Data is the EFS category of prompts, responses, and model reasoning, encrypted in Anthropic's format.